**I've built against plenty of REST APIs, so I assumed I'd remove a skill version in the Claude API by sending DELETE to `/v1/skills/{skill_id}/versions`. Is that the right path?**

No, that path is missing a segment. The Claude API's Delete Skill Version endpoint names the version in the URL:

```
DELETE /v1/skills/{skill_id}/versions/{version}
```

It deletes one version of a skill, and two path parameters identify that version: `skill_id` for the skill and `version` for the particular version. The shorter path you tried, `/v1/skills/{skill_id}/versions`, belongs to Create Skill Version (POST) and List Skill Versions (GET). Delete Skill Version shares its longer path with Get Skill Version, which uses GET to retrieve one version.